Whether a Claude Cowork workspace is saved on a member's machine or with their Claude account comes down to session type. On Team and Enterprise plans, running in the cloud on Anthropic's infrastructure puts it with the account, while running locally leaves the data on the user's own computer. This storage split applies to Cowork projects, the workspaces that organize tasks.